# Troubleshooting: Problems After Upgrading to Anthropic Python SDK v1.0

Version 1.0 of the Anthropic Python SDK, released August 20, 2026, includes breaking changes. Find the symptom that matches yours.

**The project runs on Python 3.9 or older.** v1.0 requires Python 3.10 or later, so upgrade the interpreter first.

**Tracing or HTTP mocks stopped seeing Claude API traffic.** The SDK's HTTP layer is now `httpx2`, a maintained fork of `httpx` with a compatible API. If your tracing or mocking library works by patching `httpx`, add this call at startup:

```python
import httpx2

httpx2.alias_httpx()
```

**A custom HTTP client, timeout, or transport was built from `httpx`.** Construct your `http_client`, `Timeout`, and transport objects from `httpx2` instead. Code that uses the `DefaultHttpxClient` helpers needs no edit, because those helpers did not change.

**A Messages call that passes sampling parameters broke.** The `temperature`, `top_p`, and `top_k` parameters are gone from Messages methods in v1.0. Delete them from the call.

**Text Completions code or a tool runner option broke.** The release removed long-deprecated surface, which includes the legacy Text Completions API and the tool runner's client-side `compaction_control`.

**Parsing a raw response on the async client no longer yields the result.** Results from `.with_raw_response` on the async client must now be parsed with an await:

```python
parsed = await response.parse()
```

**`AnthropicBedrock` raises an error about the region.** Earlier versions fell back to `us-east-1` when no AWS region was configured. In v1.0 a missing region is an error, so configure one explicitly. An application that depended on the old default should set `us-east-1` to keep its behavior.

The v1 migration guide in the `anthropic-sdk-python` GitHub repository lists every change with before-and-after snippets.